An IT manager is asked to let a support-ticket tool, built on the Claude API, charge its usage to his company's Anthropic account. He assumes that because his company pays, his company's settings will govern the tool's requests.

That assumption is wrong under linked billing, the beta feature that bills a customer's usage of a product to the customer's Claude Platform organization. Linked requests run in the product's organization. For that reason the rate limits, data retention, and encryption keys that apply belong to the product's organization. The customer's own arrangements, like IP allowlists and zero data retention, don't apply to these requests.

To learn which rate limits, retention, and keys will govern the requests, the manager has to look at the tool maker's organization. His own organization's settings won't tell him.